A data scientist at a logistics firm spends her week moving between several stages of machine learning work on DataRobot. She cleans data on Monday, trains models midweek, and checks deployed models on Friday. She wants Claude to have DataRobot-specific help across that whole range instead of for one step.

DataRobot Agent Skills is a plugin in the Claude marketplace that covers this spread. Its listing describes it as DataRobot skills for AI/ML workflows and names nine areas: model training, deployment, predictions, feature engineering, monitoring, explainability, data preparation, App Framework CI/CD, and external agent monitoring. Her Monday, midweek and Friday tasks match data preparation, model training and monitoring on that list.

The plugin's page is at claude.com/marketplace/plugins/datarobot-agent-skills, where an "Add to Claude" link appears beneath the description.